`provider_config` is the only required argument of the `anthropic_beta_external_storage` resource in the Anthropic Terraform provider. Its nested attributes, `aws` and `gcp`, are each optional. The argument cannot be updated in place, so changing it destroys and re-creates the resource.

```terraform
resource "anthropic_beta_external_storage" "example_beta_external_storage" {
  provider_config = {
    aws = {
      account_id  = "111122223333"
      bucket_name = "acme-safety-retention"
      region      = "us-east-1"
    }
  }
}
```

This example uses the `aws` attribute.